**Before and after: converting an agent to on-demand tools**

An operations agent, written with the Anthropic Python SDK, has tools for GitHub, Slack, Sentry, Grafana and Splunk.

**Before.** Every definition loads into the context window at the start. For a typical setup with these five servers, that can mean roughly 55k tokens used before any work begins.

**After.** The agent uses the tool search tool, which lets Claude search the catalog and load only what the task requires. This approach scales to hundreds or thousands of tools. The conversion starts with a model check: tool search, in both its regex and BM25 variants, is available on Claude 4.5 and later models. The agent uses `claude-opus-5-6`, which qualifies.

The code changes are small. The search tool joins `tools`, and each ordinary definition gains `"defer_loading": True`, which holds it back until a search finds it. The `get_weather` tool below stands in for the full catalog.

```python
import anthropic

client = anthropic.Anthropic()

catalog = [
    {
        "name": "get_weather",
        "description": "Get the weather at a specific location",
        "input_schema": {
            "type": "object",
            "properties": {"location": {"type": "string"}},
            "required": ["location"],
        },
    },
]

tools = [
    {"type": "tool_search_tool_regex_20251119", "name": "tool_search_tool_regex"}
] + [{**tool, "defer_loading": True} for tool in catalog]

response = client.messages.create(
    model="claude-opus-5-6",
    max_tokens=2048,
    messages=[{"role": "user", "content": "What is the weather in San Francisco?"}],
    tools=tools,
)
```

The search tool entry has no `defer_loading` key, because it must stay non-deferred. The request still carries every definition; what shrinks is the portion that enters the context. A request generally loads only the 3–5 tools it needs, and the typical reduction in definition tokens is over 85 percent.